**Registration-order guardrail in `virtual-agent/ios`**

The `virtual-agent/ios` skill in the partner-built Zoom plugin lists three hard guardrails for Zoom Virtual Agent on iOS, and the first concerns timing: "Register scripts and handlers before web interaction." In the skill's model, the app injects `window.zoomCampaignSdkConfig` with `WKUserScript` and registers message handlers for the exit, common and handoff flows. The guardrail requires that this registration come first. The plugin is in Anthropic's knowledge-work-plugins repository.